**Does turning on HIPAA readiness change how long local session transcripts stay available?** I assumed every Claude Enterprise org gets the same window.

It does change it. In the Compliance API, a local session is one that ran on a user's machine, such as Claude Code in a terminal or Cowork in Claude Desktop. Three retention periods exist for those transcripts:

- 30 days in an organization with HIPAA readiness enabled
- the organization's custom conversation retention period, when a finite one is set
- 6 years by default

Retention depends on where the session ran, so these figures describe local sessions only. Remote sessions, such as Cowork in the cloud, have no default retention period and follow their own deletion rules.